**The "Custom" connector level in Claude Enterprise roles**

"Custom" is the setting on a connector, within a Claude Enterprise custom role, that lets its tools be set one by one. It makes it possible to grant a single tool without granting the whole connector. Set the connector to "Custom," set the wanted tool to "Always allow" or "Needs approval," and leave the remaining tools "Blocked." The organization-wide tool policy still caps whatever the role grants.